**The design reasoning behind the launch-your-agent skill**

launch-your-agent is a Claude Code skill, published as a reference implementation in Anthropic's GitHub repository of that name, that helps a technical founder build on Claude Managed Agents. Its file cma-primitives.md ends with design notes for a flow of about 60 minutes.

The notes begin with how little is needed to get started. The short path runs agent → environment → session → `user.define_outcome`. The agent is a versioned configuration of model, prompt and tools, the environment is where it runs, the session is one running instance, and the final event defines the outcome to work toward. Since a technical founder can run curl, the `ant` CLI or the SDK directly, the notes say of this path, "expose it, don't hide it."

On value, the notes argue that the payoff of a managed agent is Outcomes plus Memory. Outcomes supply a self-grading stop condition, which acts as both safety rail and quality loop. A memory store is "what makes run #10 smarter than run #1", and the notes call it a strong candidate for the headline differentiator versus a chat.

For safety, the recommendation is to rely on native rails instead of hand-rolled guardrails. Six are named: `always_ask` permission policies, the `limited` networking allowlist, `read_only` memory, the `max_iterations` bound, a per-session `budget` and a workspace spend limit.

The hour can credibly close, the notes say, with the founder's agent live on a recurring schedule. A scheduled deployment combines cron, timezone and initial events in a single call, and the notes describe it as the "this is a *worker*, not a chat" moment. They advise a manual `run` as an instant test before the cron is trusted.